**New sandbox pods can't run sessions after file copying is turned on**

When new Kubernetes sandbox pods stop being able to run any session right after file copying is enabled on a self-hosted Claude Managed Agents deployment, check how the sandbox images were built. An image that predates the release's scripts and `ant` version causes this failure. The effect isn't limited to sessions that use files. To avoid it, build all sandbox images, your own as well, with the scripts and `ant` version in the release's archive before enabling copying for the preview Files API.